Seeing a third company's name in the path between Claude and her campground-reservations MCP (Model Context Protocol) server, a curious developer wonders which hops can actually see a campsite query.

In MCP tunnels on Claude Platform (research preview; access must be requested), Cloudflare operates the underlying network, while Anthropic provisions and controls the tunnel itself. The transport provider cannot read request or response payloads. The reason is inner TLS, a second TLS handshake between Anthropic's back end and the proxy, the Anthropic routing container she runs. The proxy presents a server certificate signed by a CA she registered on the tunnel, and she alone holds the private key.

So the tunnel edge (Cloudflare's servers) and cloudflared (the connector container) sit on the wire and handle ciphertext only. Within her network, the proxy is the first place where a campsite query becomes readable.